**Lesson reflection in "AI capabilities and limitations"**

The reflection in "AI capabilities and limitations," a lesson in Claude Academy's AI Fluency for K-12 Educators course, asks each learner to name two tasks. One is a task they will hand off to AI, and the other is a task they will verify. The choice is meant to rest on what the lesson taught about how AI works, from its training data to its tendency to sound confident when it is wrong.